**Sending Claude Code traffic to Amazon Bedrock via a gateway**

A developer whose gateway team has specifically named Amazon Bedrock needs Claude Code to do three things: address the organization's LLM gateway (its proxy to the model provider), leave requests unsigned by cloud credentials because the gateway holds them, and use Bedrock as the provider. Those jobs map in order to `ANTHROPIC_BEDROCK_BASE_URL`, `CLAUDE_CODE_SKIP_BEDROCK_AUTH`, and `CLAUDE_CODE_USE_BEDROCK`. Bash and Zsh users set them with `export NAME=value`. The PowerShell version follows:

```powershell
$env:ANTHROPIC_BEDROCK_BASE_URL = "https://llm-gateway.example.com/bedrock"
$env:CLAUDE_CODE_SKIP_BEDROCK_AUTH = "1"
$env:CLAUDE_CODE_USE_BEDROCK = "1"
```